Changing a single setting, such as the jurisdiction, the supervision style, a practice-area template or the clinic profile, does not require repeating the full cold-start interview that a professor completes once to set up Legal Clinic, a plugin in the Claude marketplace. For such a one-item change, the plugin supplies a guided skill called `customize`.